An infrastructure engineer, Leila, maintains a dozen helper agents for her team in Claude Code. One of them runs slow, costly load simulations, and she wants it off limits while every other helper stays usable. Her workaround is a long list naming the eleven permitted ones, which she has to edit whenever a colleague adds a new helper.

That list is the `Agent(agent_type)` syntax in an agent's `tools` field, for example `tools: Agent(worker, researcher), Read, Bash`. It names the subagent types an agent may spawn, so it suits a small permitted set, and it applies only when the agent runs as the main thread with `claude --agent`.

Leila's goal is the reverse: block particular subagent types and allow all the rest. Claude Code handles that through the `permissions.deny` setting, so she should deny the simulation subagent there instead of maintaining the allow list.